`$client->beta->webhooks->unwrap()` verifies an incoming Managed Agents webhook in the Claude PHP SDK, where it belongs to the beta namespace. It is called with the request body read from `php://input` and the headers from `getallheaders()`. The method checks the signature against `ANTHROPIC_WEBHOOK_SIGNING_KEY`. It either returns the typed event or throws `Anthropic\Core\Exceptions\WebhookException`.

```php
$event = $client->beta->webhooks->unwrap(file_get_contents('php://input'), getallheaders());
```